**SourceKit-LSP and the Swift toolchain**

SourceKit-LSP is the Swift language server used by swift-lsp, Anthropic's Claude Code plugin that provides code intelligence for Swift projects. The server is included with the Swift toolchain, so installing Swift is the way to obtain it. Once Swift is installed, the command `sourcekit-lsp` should be available in the PATH, the list of directories that the shell searches for commands. The project's own repository is at https://github.com/apple/sourcekit-lsp.